Sending `computer_20251124` to Claude Opus 5.5 on the Claude API produces a 400 error, because that model is among those that refuse earlier computer use versions. The request has to declare `computer_toolset_20260801` instead. That fix does not carry over to every model. On Claude Opus 4.5, Claude Opus 4.6, Claude Opus 4.7 or Claude Sonnet 4.6, the only working computer use version is `computer_20251124`, sent with a beta header.